**`SDKMcpResourceLink`**

`SDKMcpResourceLink` is the TypeScript Agent SDK type for one file that an MCP tool returned by reference. Claude Code creates each entry from a `resource_link` block in the tool's result. The list of entries is delivered in one of two places: the `resourceLinks` field on `SDKUserMessage.tool_use_result`, or, when the tool call finished in the background, the `resource_links` field on `SDKTaskNotificationMessage`. The type requires Agent SDK v0.3.257 or later.

```typescript
// On SDKTaskNotificationMessage
resource_links?: SDKMcpResourceLink[];
```